A technical writer maintains her engineering department's internal documentation, and the engineers have asked whether Anthropic's Engineering plugin can be hooked up to the wiki where all of it lives. Their wiki is Guru, and she does not know whether that is a problem.

The Engineering plugin, published in the anthropics/knowledge-work-plugins repository, treats documentation tools as its Knowledge base category. Plugin files name it with the placeholder `~~knowledge base`, which stands for whichever such tool the user connects. Notion is the included MCP server for this category. Confluence, Guru and Coda are listed as other options.

Guru is therefore a named alternative rather than an included server. The team would connect a Guru MCP server, and `~~knowledge base` would then refer to Guru, since any MCP server in the category works.